**`/memory` in Claude Code**

`/memory` does three things in Claude Code: it lets you edit `CLAUDE.md` files, it enables or disables auto memory, and it shows auto memory entries. In a first session in a repository, it pairs with `/init`, which generates a starter `CLAUDE.md` that you can then refine by running `/memory`.